**Q: So with Waybill.ge installed, Claude can send payments from my TBC Bank account?**

No, the bank access that Waybill.ge lists is read-only. The plugin, which connects Claude to a company's financial systems in Georgia, lets users ask questions about their bank accounts in plain language, and read-only access means viewing information without altering it. Three banks are named: Bank of Georgia, TBC Bank and ProCredit Bank. Your TBC Bank account is therefore covered, but for questions about it. The actions that the Waybill.ge listing does describe concern documents: issuing RS.GE e-waybills and e-invoices, and confirming or rejecting petroleum special invoices that you receive.